**From a loose topic to something a grader can test**

"Named-operator economics" tells a writer agent what to cover but gives a checker little to verify. Restated as GAAP net loss from a 10-K or 10-Q, with the citation pointing at the filing on sec.gov, it becomes a check that can actually be run. The detail belongs in the rubric, which should in every case exceed the task in specificity. For Outcomes in Claude Managed Agents (beta), this principle is making each criterion checkable.